Permission modes are the Claude Agent SDK's global control over Claude's tool use. Six are supported: `default`, `dontAsk`, `acceptEdits`, `bypassPermissions`, `plan`, and `auto`. An app can choose one when it calls `query()`, through `permission_mode` in Python or `permissionMode` in TypeScript. The choice isn't fixed for the whole session, since a streaming session can switch to a different mode dynamically while it is active.